**Q: My MCP client has the server's tool list. How do I actually run one of those tools?**

Send a `tools/call` request. In the Model Context Protocol (MCP) specification version 2026-07-28, `tools/call` is the JSON-RPC method a client uses to invoke a tool that the server provides. The message type is `CallToolRequest`, and it has four fields, none of them optional:

```ts
interface CallToolRequest {
  jsonrpc: "2.0";
  id: RequestId;
  method: "tools/call";
  params: CallToolRequestParams;
}
```

`jsonrpc` is the fixed string `"2.0"`, `id` is a `RequestId` identifying this request, `method` is the literal `"tools/call"`, and `params` is a `CallToolRequestParams` object naming the tool to run. Because the message carries an `id`, it is a request that expects a response, unlike a JSON-RPC notification.